Keeping `page` exactly as it was, or still omitting it if the failed call had none, is how a client recovers when the Compliance API's local session messages endpoint reports that too many large transcripts are being read. Each attempt follows a pause of `retry-after` seconds. Without that header, the pause starts at 1 second and doubles up to 60. The cycle repeats as often as needed, and an error that persists across runs goes to your Anthropic representative along with the `request-id` header. This procedure applies to the 429 with error code `transcript_read_server_busy`.